An in-house lawyer finds a steady stream of vendor confidentiality agreements in her inbox, each needing comparison against the company's standard positions. She asks how another legal team shortened that first read.

Cyera, a cybersecurity company, gave its legal team a Claude Cowork plugin with 20 playbooks that pre-reviews inbound NDAs (non-disclosure agreements). Anthropic's case study says the legal team launched the plugin on day one. Inbound vendor NDAs get assessed against Cyera's positions, including whether terms overstep or run too weak. Response bullets are then drafted for a lawyer to review and send. This matches the shape the case study describes across Cyera's Claude workflows, in which an agent does the repetitive first pass and a person reviews before anything goes out.